Camille, a systems administrator in Lyon, types on a French AZERTY keyboard. Before defining a Control+A shortcut in Claude Code, she started working out which letter sits at that spot on an American keyboard, in case she needed to write that letter instead.

No translation is needed. Under layouts that rearrange Latin letters, such as AZERTY, Claude Code matches a keybinding by the letter that the key types. Pressing Ctrl and the key labeled A triggers `ctrl+a`, so Camille writes `ctrl+a` in `~/.claude/keybindings.json` and presses the key marked A.

Matching by US-layout position belongs to a different case: non-Latin layouts such as Cyrillic, in terminals that use the Kitty keyboard protocol and report the position. One caution applies to her choice of key: Ctrl+A is also the GNU screen prefix, so it may conflict inside that multiplexer.